Looking up a company, an investor or a person from inside Claude is covered by three tools named `find_company`, `find_investor` and `find_person`. Two further tools from the same plugin are `get_person_email` and `get_entity_memberships`. The plugin that provides all five is Specter, which the Claude marketplace lists under "Company discovery & research" and whose listing says users can find contact details within their conversation.